**Q: I remember the Credit top-ups export in Claude for Government only reaching back 30 or 90 days. Is that still the cutoff? Some credit files have also vanished from my download.**

That cutoff is gone. In Claude for Government release 2026.12.16.1, the **Credit top-ups** export was changed so that it no longer stopped at the last 30 or 90 days.

The missing files probably come from the same release. It removed empty credit files from the **Download** menu on an organization's **Analytics** page, and from that menu's ZIP archive as well. A credit file with nothing in it is left out of both places, so don't rely on every credit file being present in the archive.